**Some machines on our Claude for Manufacturing floor view have dashed outlines while others are colored in. What's the difference, and how are the zones drawn?**

In the floor schematic defined by the plugin's artifact style guide, a colored machine box shows a state. It is filled with that state's soft token and stroked with its strong one, from `--good`, `--warn` or `--critical`. A dashed box marks one of three other cases: *No data*, *OEE N/A* or *mapping not confirmed*. Those use a `--paper` fill with a dashed `--line` stroke. Zones are drawn as `--paper-raised` rectangles, or as outline polygons, with a `--line` stroke and the zone name in `--text-sm` and `--ink`.